**Claude Tag's guest-channel default**

Claude Tag, in beta on the Team and Enterprise plans, has a default that blocks Claude in any Slack channel with a guest present. In channels, Claude works with access attached to the channel's scope. A channel with guests would put people from outside the organization in front of that access. This counts as a new kind of reach for Claude, so it should go to the organization's risk owner.